**Q: Quickest way to test the org activity summary from a terminal?**

Call Get Activity Summaries with curl, using `-G` so that `starting_date` is sent as a query parameter on the GET request:

```bash
curl -G https://api.anthropic.com/v1/organizations/analytics/summaries \
    -H 'anthropic-version: 2026-10-21' \
    -H "Authorization: Bearer $ANTHROPIC_API_KEY" \
    -d 'starting_date=2026-09-01'
```

The key in `$ANTHROPIC_API_KEY` goes in the `Authorization` header as a bearer token and needs the `read:analytics` scope, and the organization must be on a Claude Enterprise plan. `starting_date` is a UTC date in YYYY-MM-DD format, no earlier than 2026-01-01. With `ending_date` left out, the last entry covers the most recent available day, and data typically lags by one day.